**`ZOOM_SDK_KEY` and `ZOOM_SDK_SECRET`**

`ZOOM_SDK_KEY` and `ZOOM_SDK_SECRET` are the two `.env` variables marked as required in the Meeting SDK reference of the Zoom plugin for Claude, a partner-built plugin in Anthropic's knowledge-work-plugins repository. The key is the Meeting SDK signature issuer identity, and the secret is the signature generation secret.

```
ZOOM_SDK_KEY
ZOOM_SDK_SECRET
```

Both values are found at Zoom Marketplace -> Meeting SDK app -> App Credentials. The secret must never be exposed in frontend or mobile clients.